# Annotated Event Log: A Run That Met the Budget

The log below follows one workflow run in Claude Managed Agents (beta). A workflow run executes a program that the agent wrote to coordinate other agents, and phases are its named stages. Only event types are shown.

```text
1  workflow_run.created
2  workflow_run.status_idle
3  workflow_run.status_running
4  workflow_run.phase_started
5  workflow_run.status_idle
6  workflow_run.phase_ended
7  workflow_run.status_ended
```

**Line 1.** The run is now open. Nothing says that it's working yet.

**Line 2.** The session had already reached its budget when the agent started the run, so the run began idle, meaning paused. A run that starts idle might send this event first. The event never states a cause. We know it only because we watched the budget.

**Line 3.** We raised the budget and work began, well after line 1. Removing the budget does the same. Had an interrupt also paused the run, neither change would have resumed it.

**Line 5.** The new budget was reached, which paused the running run. An idle run still counts as open.

**Line 6.** We archived the session, and the run's end closed the phase that was still open. Each phase that starts gets its end event before the run's final event. That end event doesn't report whether the phase's work completed.

**Line 7.** This is always a run's last `workflow_run.*` event, and it carries `result`. Ordinarily the agent then gets a turn to read how the run ended. After an archive or termination, as here, that turn never comes. It comes later at the budget or while the primary thread waits on your client, and it might not come after an interrupt. With async tools, the agent can read the ending while a call waits on your client.